TTLT is another name some developers use for time to finish, the duration until a Claude API response is complete. For a single request, that is the whole definition. Agents need a wider view, because their users wait for the entire task. The relevant duration there covers every call in the agent's loop along with everything that happens between those calls, such as tool execution.